Whether a pending browser action runs can come down to one boolean in the beta browser toolset of the Claude Python and TypeScript SDKs: `true` (Python: `True`) lets it go ahead and `false` (Python: `False`) refuses it. In TypeScript the answer may arrive as a `Promise<boolean>`, so the function can await a person's reply. The function giving that answer is the `confirm` callable, and its argument is a `BetaConfirmContext`.

```typescript
import type { BetaConfirmContext } from "@anthropic-ai/sdk/helpers/beta/toolsets";

// askUser is your own function for asking a person
const confirm = async (ctx: BetaConfirmContext): Promise<boolean> =>
  askUser(`Allow ${ctx.member}?`);
```